**Do I need an extra auth library in Python to use keyless Claude access from GitHub Actions? I figured I'd be writing OAuth code.**

The regular package is enough: `pip install anthropic`. Under Workload Identity Federation (WIF), the Python SDK does the token exchange, so your script contains no API key and no token logic.

```python
import anthropic

client = anthropic.Anthropic()

message = client.messages.create(
    model="claude-opus-5-6",
    max_tokens=1024,
    messages=[{"role": "user", "content": "Hello, Claude"}],
)
print(next(block.text for block in message.content if block.type == "text"))
```

The client, built with no credentials, picks up five variables from the job environment: `ANTHROPIC_FEDERATION_RULE_ID`, `ANTHROPIC_ORGANIZATION_ID`, `ANTHROPIC_SERVICE_ACCOUNT_ID`, `ANTHROPIC_WORKSPACE_ID` and `ANTHROPIC_IDENTITY_TOKEN_FILE`. This assumes the workflow is configured for WIF, with an earlier step writing GitHub's identity token to the file that the last variable names.